**I look after our team's Checkly account. I think the MCP server also handles admin things like members and environment variables, but can you confirm?**

It does. Checkly MCP, Checkly's official MCP server in the Claude marketplace, has six account tools. `get-account-entitlements` covers the account's entitlements, and `list-account-members` and `invite-account-member` cover membership. Three more handle account environment variables: `list-account-environment-variables`, `get-account-environment-variable` and `create-account-environment-variable`. Two of the six make changes, namely the invite tool and the tool that creates an environment variable. The marketplace listing names both live Checkly account context and account environment variables among the situations in which an agent should use the server.